Putting one person's video on screen in a React app for the Zoom Video SDK calls for two nested components. The inner one receives the participant in a `user` prop and draws that stream, and the outer one is a mandatory container around all such players. In `@zoom/videosdk-react` the player is named `VideoPlayerComponent` and its required wrapper is `VideoPlayerContainerComponent`.

```tsx
const participants = useSessionUsers();

<VideoPlayerContainerComponent>
  <VideoPlayerComponent user={participants[0]} />
</VideoPlayerContainerComponent>
```